**The `associations` array and the v4 associations API for HubSpot engagements**

The `associations` array and the v4 associations API are the two ways to link a HubSpot engagement (a call, email, meeting, note or task) to a contact, company or deal. As the `hubspot` plugin's endpoint reference in anthropics/claude-tag-plugins describes it, the array is an optional part of the create request, so the link is made as the record is created. The v4 API is used afterward, on a record that already exists.

```
POST /crm/v3/objects/{type}
Body: {properties, associations?}

PUT /crm/v4/objects/{from}/{fromId}/associations/{to}/{toId}
Body: [{associationCategory, associationTypeId}]
```